Split view in Claude Desktop widened its scope in v18.19841.1 (2026-12-01). Claude in a local Code session could open the user's other Code sessions beside it, where earlier it was limited to sessions it had started. In Manual, Accept edits and Plan modes, Claude asked the user first. Opening a session could start it and continue its work, just as when the user opened it.